# Decision guide: who delivers Claude Desktop updates on Claude for Government devices

The answer depends on the platform and on who uses the device. Two controls recur below: **Block automatic updates**, a setting on the Claude for Government Config page, and `disableAutoUpdates`, a key in the device's configuration profile.

**Mac or Windows computer with automatic updates left on.** The app updates itself. From Claude Desktop 18.35363.0 onward, a device carrying the agency's profile does not check for updates until the user has signed in to Claude for Government. A device that needs a newer version before that sign-in must get it from the administrator.

**Mac used by one person who is not an administrator.** macOS can request an administrator's credentials before an update installs. Choose the `.pkg` of Claude Desktop 7.37095.0 or later, deployed by the procedure for Macs with standard user accounts. Updates then go in without the request once the user has signed in to Claude for Government. Redeploy the `.pkg` the same way if the request comes back.

**Mac shared by several people.** The `.pkg` doesn't end the request for all of them. Add `disableAutoUpdates` to that Mac's profile, and have a tenant administrator turn on and lock **Block automatic updates** for a directory group containing those users, after checking what happens when someone belongs to more than one group. The agency then deploys every new version to all Macs and Windows computers that group members use.

**Linux device.** Claude Desktop never downloads or installs updates itself. apt does so after a standard install, and the agency does so after an offline install, regardless of either control. To stop the app from checking Anthropic's update hosts for a new version, apply both controls, placing the key in `/etc/claude-desktop/managed-settings.json`.